OAuth is the sign-in layer that each MCP server behind a Claude Enterprise MCP tunnel should require. Implement it as the MCP authorization specification describes (https://modelcontextprotocol.io/specification/2025-11-25/basic/authorization). It protects against unauthorized use of MCP tools by traffic that has already reached the server. An organization should also check whether OAuth sign-in needs to be set up through the tunnel as well.